**Q: If I have two apps connected that could both handle a request, Claude just silently picks one for me, right?**

No. Anthropic's April 23, 2026 announcement about connectors (outside apps linked to Claude) says that when more than one connected app could help answer a question in the Claude apps, Claude shows them all and lets you choose. The options do appear in an order. In Anthropic's words, "When two connectors could help, you see both, ranked by what's most useful to you." Claude ranks the candidates, and the selection among them is left to the user.